A non-lawyer who reaches certification of an AI impact assessment without attorney review is given two kinds of help. One is a single-page summary to bring to an attorney, setting out the system, its regulatory classification, risks, mitigations, residual risk, open questions and points to ask. The other is a way to find counsel through a professional regulator's referral service, such as the Law Society (Scotland, NI, Ireland, Canada, Australia), SRA/Bar Standards Board (England & Wales) or the state bar (US). Claude gets these instructions from aia-generation, a skill in the ai-governance-legal plugin of anthropics/claude-for-legal.